**Modeling Purview label results as TypeScript types**

A typed model makes the uncertain cases of `purview_sensitivity_labels` hard to overlook. The Compliance API uses this field, in beta for Claude Enterprise, to report the Microsoft Purview sensitivity labels that an uploaded file had.

```typescript
interface LabelEntry {
  label_id: string;
  entra_tenant_id?: string | null;
  set_at?: string | null;
  has_protection?: boolean | null;
  label_name?: string | null;
}

interface LabelField {
  type: string;
  labels?: LabelEntry[];
}

type Outcome =
  | "found" | "unreadable" | "not_applicable"
  | "not_checked" | "no_answer";

function outcome(field?: LabelField | null): Outcome {
  if (field == null) return "no_answer";
  switch (field.type) {
    case "found":
    case "unreadable":
    case "not_applicable":
      return field.type;
    default:
      return "not_checked";
  }
}
```

`label_id` is the sole required member of `LabelEntry` because each entry carries the label's GUID, while any other field can be absent or `null`.

`type` is declared as `string` so that an unfamiliar value reaches the `default` branch, which follows the rule that an unlisted `type` counts as `not_checked`. That value otherwise means that Anthropic didn't read the labels, as happens with files over 30 MiB, or that the read didn't finish.

`unreadable` stays separate. It means Anthropic couldn't read a label, for instance from an Office file that is damaged, password-protected, or in an older format. `not_applicable` covers kinds of file that Anthropic doesn't read labels from, such as images.

`no_answer` is this program's own name, not an API value. It stands for an omitted or `null` field, where Anthropic recorded nothing and the file may still be labeled. An organization that doesn't get labels, an upload from before labels were on, and some ways of adding a file all lead there.

A `found` outcome needs care as well, since `labels` holds 16 entries at most and may be empty or incomplete.